**Design note: Previous and Next buttons for a Workspace member table**

Our admin screen shows the members of a Workspace in a table, fed by List Workspace Members, a beta organization endpoint of the Claude API (`GET /v1/organizations/workspaces/{workspace_id}/members`). This note records how the two navigation buttons map onto the endpoint's cursor pagination. A cursor here is the ID of an object that marks where a page starts or ends.

Every response has four top-level fields: `data`, `first_id`, `has_more` and `last_id`. The `data` field is an array of `BetaWorkspaceMember` objects and fills the table rows. The screen stores the two ID fields as its navigation state.

| Button | Stored value | Query parameter | Page returned |
|---|---|---|---|
| Next | `last_id` | `after_id` | Immediately after that object |
| Previous | `first_id` | `before_id` | Immediately before that object |

The pairing follows from what each value is. Because `last_id` is the final ID in the `data` list, sending it as `after_id` continues past the bottom row. Because `first_id` is the opening ID in the `data` list, sending it as `before_id` steps back above the top row.

Both `after_id` and `before_id` are optional strings, so the initial load sends neither, and each button click sends the one that matches its direction. The fields `first_id` and `last_id` can each be a string or null. The state model declares them nullable, and the screen disables a button whenever its stored cursor is null.